The requirements for a new checkout feature live on the product team's whiteboard, but Daniel, the backend developer who has to build it, works from files on his own machine. He would like those requirements saved locally before he plans the work.

The Miro plugin for Claude Code includes a skill for this step, one of its skills for development workflows:

```
/miro-code-spec
```

It extracts the content of a Miro board into local spec files, meaning specification files kept on his side, for planning and implementation. Daniel connects his Miro workspace, shares the URL of the requirements board, and asks in natural language. The plugin's listing gives "Extract specs from the board" as an example prompt, and the right skill loads automatically from a request like that. He then has spec files to plan and implement the checkout feature from.